**Q: I'm new to Claude Code. How should I pick a model and an effort level? Do I need to adjust both for every task?**

Lydia Hallie's article "Choosing a Claude model and effort level in Claude Code" (July 7, 2026) treats the two differently. For the model, match it to the work: choose smaller models for more routine tasks and larger models for more complex or ambiguous tasks. For effort, the setting that controls how much work Claude does on a request, start with each model's default level. If you tune it, the article advises treating it as a general preference based on the type of work you do, rather than something you decide task by task.